**Questions and answers about Anthropic's study of how people check Claude's work**

*Who took part?* Anthropic used Anthropic Interviewer to collect stories from 129 Claude Academy participants about how they vetted the quality and accuracy of recent work with Claude. The results appear on Claude Academy in the Education Report "How people check Claude's work."

*Do the numbers describe all Claude users?* No. Most respondents had used Claude every day for six months or longer, so the findings serve as a catalog of good practice, and the report claims no prevalence beyond this sample.

*Did people mostly just reread the output?* Anthropic expected that, but 51% of those interviewed described verifying Claude's output against something external, such as source documents, official docs, their own data, another person, or another AI. It was the most commonly reported practice, and 10% of the checkers combined several independent checks. Reading through with no outside validation was the minority approach, particularly for technical tasks.

*Was lack of time the main obstacle?* It was not. Among the 62 participants who named a barrier, missing subject matter expertise came first, because judging an answer is difficult without knowing what good looks like. Some non-technical participants said that when Claude led them through software-development solutions, they could not separate good code or architecture decisions from bad ones.

*What happened after someone missed an error?* The interviews contained 18 meaningful accounts of a Claude error slipping through, and half of those people said the experience changed how they work. They restructured their workflows and refined their toolkit of checking practices. They did not simply check harder, and they did not become experts in a new field overnight.